Suppose an application stores an agent's replies in its own database while also showing them live. In Claude Managed Agents (beta), the text to store comes from the buffered `agent.message` event, since that event is authoritative in every case. The live text comes from event delta previews, which are delivered on a best-effort basis and meant for display. Storage code that disregards the preview events loses nothing, because the stream's completeness and correctness do not depend on them.